A front-end developer watches Claude make five edits in a row in VS Code. The second edit introduces a type error, but the problem is reported alongside the fourth edit. She first suspects that the fourth edit caused it and spends a few minutes reading the wrong diff.

The timing comes from a speed improvement in the Claude Code VS Code extension, version 2.1.327 (November 17, 2026). When Claude makes several edits in a row, the queued edits share one wait for new problems, meaning the errors and warnings that appear after a change. Sharing that wait made runs of consecutive edits faster.

The trade-off is that a problem may be reported with a later edit than the one that caused it. When tracing such a report, she should look at the earlier edits in the same run as well.